**Is prompt caching on by default in the Claude API?**

*I switched to `role: "system"` messages mid-conversation on Claude Opus 5.6 to protect the cache, but I'm still billed full input price every turn. Doesn't Claude cache repeated history by itself?*

No, you have to opt in. When a request lacks a `cache_control` field, nothing gets cached, and each call is charged the regular input token price for the entire conversation. A mid-conversation system message preserves an existing cached prefix, but it doesn't turn caching on.

Either of two forms enables it: automatic caching through the top-level field, or an explicit cache breakpoint. In the Python SDK, the automatic form is one argument to `client.messages.create`:

```python
cache_control={"type": "ephemeral"}
```

The conversation must also reach the minimum cacheable prompt length.